Working out what share of the token allowance is still unused takes two numbers: tokens remaining and the token limit. On the Claude API, reached with an official OpenAI SDK through Anthropic's compatibility layer, the first number sits in OpenAI's usual header, `x-ratelimit-remaining-tokens`, and the matching reset header `x-ratelimit-reset-tokens` has full support too. The second number is not under OpenAI's `x-ratelimit-limit-tokens`, since the layer omits that header. The denominator for such a calculation comes from `x-ratelimit-tokens`.